**Q: We already use Zod everywhere. What's the preferred way to define Claude tools in the Anthropic TypeScript SDK's tool runner?**

Use `betaZodTool()`, the recommended approach for the tool runner (the beta helper that runs tools when Claude calls them). It gives type-safe definitions with Zod validation and needs Zod 3.25.0 or higher. Supply `name`, `description`, an `inputSchema` built with `z.object()`, and an async `run` function.

```typescript
import { betaZodTool } from "@anthropic-ai/sdk/helpers/beta/zod";
import { z } from "zod";

const getWeatherTool = betaZodTool({
  name: "get_weather",
  description: "Get the current weather in a given location",
  inputSchema: z.object({
    location: z.string().describe("The city and state, e.g. San Francisco, CA")
  }),
  run: async (input) => {
    return JSON.stringify({ temperature: "20°C", condition: "Sunny" });
  }
});
```